# A conversation about bulk-importing internal plugins into Claude Enterprise

*Two engineers plan to upload a large set of plugins with the Plugins API, using an Enterprise Admin API key with the `write:plugins` scope.*

**Mira:** Our marketplace listing shows 940 plugins and we have 55 more. Are we under the cap?

**Tomas:** Possibly not. A marketplace holds up to 1,000, and that count includes plugins the API doesn't list. Anthropic can raise the limit.

**Mira:** Must each plugin be zipped?

**Tomas:** No. An upload is one archive or a set of individual files. An archive is a ZIP named `.zip` or `.plugin`, compressed with DEFLATE or STORE, unencrypted, and without symbolic links. One top-level folder around everything is acceptable.

**Mira:** Some bundle an MCP server and a `templates.zip`.

**Tomas:** The `.mcpb` or `.dxt` package can stay. Any contained file ending in `.zip` has to go.

**Mira:** One plugin has `review` in both `commands/git/` and `commands/docs/`.

**Tomas:** Two commands can't share a name, nor can two skills or two agents. Commands and agents in subfolders of `commands/` or `agents/` get the subfolder in their names, which separates yours, unless the manifest names the file or subfolder directly. Also check each `SKILL.md`, in `skills/` or a manifest-listed `skills` path: valid YAML frontmatter, with a `name` and `description` free of XML tags such as `<example>`.

**Mira:** How should the importer classify refusals?

**Tomas:** Log the `message`. A broken upload rule gives `400`, unless the rule states another result, with no `error_code` and nothing stored. The message may omit some problems, and other server checks can refuse even a fully conforming upload.